A cycling retailer runs a research agent that answers questions about parts compatibility. It keeps quoting hobby forums, while the developer wants answers drawn from manufacturers' sites only. So far the only guard is a sentence in the prompt asking the agent to stay on those sites.

Claude Managed Agents has offered a setting for this since August 19, 2026. An agent's `web_search` and `web_fetch` tools can be restricted in which sites they reach. In the `configs` array of `agent_toolset_20260401`, the developer sets `allowed_domains` or `blocked_domains` on the tool's entry. An allow list of manufacturer domains fits this goal, while a block list would suit excluding a few known forums. The setting lives on each tool's entry, so limiting both tools means editing both entries.

Each tool also has an option of its own: the `web_fetch` entry accepts `max_content_tokens`, and the `web_search` entry accepts `user_location`.